An application that feels slow raises two questions: at which points is it waiting on the Claude API, and which changes would cut that waiting time while output quality holds steady? Claude Code can investigate both, by measuring those waits and then testing candidate changes. The Claude API skill offers this through one command, typed in Claude Code:

```
/claude-api latency-optimize
```